Aiko is working through the Claude Academy course "Claude with Amazon Bedrock" on her own laptop. She set up the project herself, installed version 2 of the library, copied the first line of the tool-server lesson, and got a failure before any of her own code ran.

The cause is a version mismatch in the MCP Python SDK, the official library for building MCP servers (programs that offer tools to Claude). The course uses version 1 of the SDK, and its lesson on defining tools starts with this import:

```python
from mcp.server.fastmcp import FastMCP
```

That line fails on version 2, because version 2 renamed FastMCP. To follow the lesson as written, Aiko needs to keep the SDK below version 2, either with `uv add "mcp[cli]<2"` or, using pip, with `pip install "mcp[cli]<2"`.